Priya can picture the math station she wants for her second graders: small groups, hands-on counting, short directions. What she typed into the AI tool was "make a math activity", and the result looked nothing like the picture in her head.

The missing skill is Description, one half of the Description-Discernment loop taught in Claude Academy's "AI Fluency for K-12 Educators" course. The loop alternates between telling a model what is wanted and judging what it returns. Description means communicating the vision so the model can act on it. In practice, that is describing what good looks like through clear, specific prompting that turns the vision into terms the model can use.

Priya applies it by writing the picture down: a station for second graders working in small groups, counting with objects, with directions short enough for early readers.